Job-post-builder, a skill in Anthropic's Small Business plugin, lists what Claude should mirror when the user already has a job post, interview guide or offer letter. The list covers the document's section names, their ordering, its tone, and any boilerplate that the user has established. Examples of such boilerplate are the company description, the benefits blurb, the how-to-apply language, signature blocks and legal clauses.